**An interrupted install resumes: what comes after?**

An install of a Claude Enterprise MCP tunnel stopped at setup, and a new setup token got setup to pass. Completing that install comes first. If a new certificate is still to be served, because setup added a certificate authority (CA) or the procedure calls for one, hold off on checking the tunnel's CAs until it is being served. With no such certificate pending, check them right away. Provided no CA replacement was interrupted, also consider the procedure "Switch to a CA that setup added". For research preview tunnels, all this starts at release 3.0.0.